**Can I write a budget-to-effort lookup table?**

*My plan is a helper that maps small `budget_tokens` values to `low` effort and big ones to `high`. That would automate our Claude migration nicely, right?*

Skip the helper. When you replace extended thinking's manual budget with adaptive thinking (`thinking: {type: "adaptive"}`), the old number shouldn't be converted into an `output_config.effort` level. Effort guides how deeply Claude thinks, but it doesn't guarantee a token count the way your table would imply. Start each workload at Anthropic's recommended effort level, run your own evaluations at several levels, and keep the one that the results support. If the budget served as a cost ceiling, use `max_tokens` for that, since it caps thinking and response text combined.